Right after a policy update, a support engineer named Aoife finds that she can't sign in to her company's cloud gateway from Claude Code. The `/login` command names a problem with a network list. The administrator had written the company's address block as a plain string with no brackets.

That list is `gatewayInternalNetworks`, a managed-only setting in Claude Code v2.1.268 or later that declares the public IPv4 blocks an organization numbers its internal network from. If any entry is invalid, or the value isn't a list of strings, `/login` names the problem and refuses new gateway sign-ins on the machine until the value is fixed. The administrator restores the array form:

```json
{
  "gatewayInternalNetworks": ["203.0.113.0/24"]
}
```

The company's real block goes in place of this documentation range, which Claude Code would refuse.